# Worked Example: A Polling Fallback for Zoom Video SDK Command Messages

Suppose a browser application built on the Zoom Video SDK for Web shares a session with a Linux native client, and the two exchange custom messages over the command channel, the SDK's means of passing data between participants in one session. The developer follows the Web command channel guide in the Zoom plugin for Claude, found in Anthropic's `knowledge-work-plugins` repository.

At first the browser's handler for `command-channel-status`, the event that reports connection changes, never runs. The guide traces this symptom to a missing `getCommandClient()` call and says the channel has to be activated by calling `client.getCommandClient()` explicitly once the join is complete. The developer adds that call:

```javascript
await client.join(topic, jwt, userName);
const cmdClient = client.getCommandClient();
```

A second problem remains: messages from the Linux client are not reaching the browser. For messages that fail to cross between SDKs, the guide points to version mismatch or timing issues between the platforms, and it advises adding a server-side polling fallback. Its sample code is:

```javascript
const pollTimer = setInterval(async () => {
    const res = await fetch(`/api/status/${sessionName}`);
    const data = await res.json();
    if (data.ready) {
        clearInterval(pollTimer);
        handleData(data);
    }
}, 3000);
```

Every 3000 ms, `setInterval` runs a function that fetches the sample status endpoint `/api/status/${sessionName}` and parses the response as JSON. While `data.ready` is not set, the function does nothing further and the timer keeps running. Once `data.ready` is set, `clearInterval(pollTimer)` ends the polling and `handleData(data)` receives the result.